**I passed `body` as a request option and my `model` and `messages` vanished**

*I expected the `body` option on `client.messages.create()` to be merged with my normal parameters, so I put just one extra field in it. Bug?*

That is how the option works. In the Anthropic TypeScript SDK (`@anthropic-ai/sdk`), the `body` request option, passed in the last argument, replaces the whole request body. On `client.messages.create()` that drops `model` and `messages`.

The `query` request option also replaces. It takes the place of any query parameters that the method would send, so repeat those inside `query` alongside your additions.

To add a single undocumented field to `client.messages.create()`, put it among the regular parameters with a `// @ts-expect-error` comment above it. The SDK doesn't validate requests against their types at runtime.